An administrator who needs to roll out Claude Code configuration across an organization has three delivery routes for one JSON document: push it through MDM (mobile device management), enter it as server-managed settings in the claude.ai console, or deploy it as a file named `managed-settings.json`. Any `//` explanations copied from an annotated example must be stripped first, since comments aren't accepted in Claude Code settings files and the content must be valid JSON.